**How Zoom webinar scopes are named in the Zoom plugin's OAuth reference**

Anthropic's knowledge-work-plugins repository on GitHub contains a Zoom plugin at `partner-built/zoom-plugin`, a Claude plugin for planning, building and debugging Zoom integrations. Its OAuth skill carries a reference file, `skills/oauth/references/granular-scopes.md`, which pairs each Zoom API endpoint with the granular OAuth scopes listed for it. A granular scope is a permission string tied to one action on one kind of resource. The file cites Zoom's developer documentation page on granular OAuth scopes, https://developers.zoom.us/docs/integrations/oauth-scopes-granular/, as its origin.

Webinar scopes in this file have the shape `webinar:<action>:<resource>`, where the action is read, write, update or delete. Most webinar endpoints appear with three variants: the base scope, the same scope ending in `:admin`, and the same scope ending in `:master`.

```
webinar:read:registrant
webinar:read:registrant:admin
webinar:read:registrant:master
```

Registrants show the pattern clearly. Add a webinar registrant uses `webinar:write:registrant`, Get a webinar registrant uses `webinar:read:registrant`, List webinar registrants uses `webinar:read:list_registrants`, and Delete a webinar registrant uses `webinar:delete:registrant`. All four also come in `:admin` and `:master` forms.

Panelists are handled in the same style. List panelists maps to `webinar:read:list_panelists`, Add panelists maps to `webinar:write:panelist`, and Remove a panelist maps to `webinar:delete:panelist`, again with both suffixed variants. One scope can serve more than one endpoint: `webinar:delete:panelist` is also the scope that the file gives for Remove all panelists.